**Our finance lead has the User role. Can I just add billing admin access on top of it?**

Not while they stay on User. In Claude Enterprise, admin permissions apply only to members in a custom role. Members on the built-in User, Admin, Owner or Primary Owner roles keep the access their role grants and can't be given extra admin permissions.

To delegate billing, change the finance lead's role to "Custom" and add them to a group assigned to a custom role with the permissions they need. This removes their previous built-in role access, so make sure their custom roles also grant the features they use day to day.